**Reusing a resumption token after a failed request**

No new token is needed when an attempt to continue a Claude turn gets no response, hits a stream `error` event, or returns a 429 or 5xx status. Resend the request with the token that it already had. A 529 whose code is `resumption_token_check_unavailable` belongs to this group and gets the same treatment. The rule covers resuming requests in Resumable Messages, available on Claude Platform with the beta header `resumption-2026-10-08`.